**What happens when I tap a link card in the Claude mobile app?**

The app asks first. In the Claude apps for iPhone and Android, tapping a link card (a card showing a site's icon with a title and text written by Claude) brings up a question before the link opens outside the app. Android has one exception: if you chose to remember a site, links to that site open without asking. Anthropic's claude.com changelog entry "Quiz, translation, and link cards on mobile" describes the remembered-site behavior for Android only.